# How to wire a locked-down JavaScript sandbox into an MCP host

These steps add programmatic tool calling to a Model Context Protocol (MCP) host, so that model-written JavaScript calls MCP tools from inside a sandbox.

1. **Confirm the fit.** Sandbox choice follows from the language the model writes, the host application's language and the degree of isolation required. For JavaScript, Deno and `isolated-vm` are example runtimes, with Rust, Node or CLI hosts. They are examples only and carry no endorsement, so assess their maturity for your case.
2. **Restrict permissions.** These runtimes are V8-based and offer fine-grained permissions. Disabling all of them gives full lockdown.
3. **Inject function stubs.** A stub is a function in the sandbox that stands in for an MCP tool and routes the call back to the host.
4. **Intercept calls without the network.** Carry stub calls over an in-process or stdio channel. That choice is what allows network permissions to remain fully denied.
5. **Dispatch to servers.** The host sends each intercepted call to the MCP server as a `tools/call` request. Steps 3 to 5 are the same for any sandbox, not just JavaScript ones.
6. **Keep the host as the only exit.** The sandbox should have no direct network access. Every external communication passes through the host in its role as broker, which enforces authorization and access control.
7. **Bound execution.** Set a timeout and a memory limit on each run to prevent runaway scripts.
8. **Filter the output.** Validate the sandbox's console output and truncate it before feeding it to the model.